# Questions and answers: keeping a way back when the self-hosted Agent Proxy changes

**Can I run Claude Code's self-hosted Agent Proxy on an older Claude Code?**
Only to roll back an update. Apart from a rollback, don't move the proxy to an older Claude Code version.

**What do I write down before updating on a VM?**
Start with the Claude Code version of the proxy's account, using the account and path from your unit, the proxy's systemd service file:

```bash
sudo -u agent-proxy -H /var/lib/agent-proxy/.local/bin/claude --version
```

Record it for a rollback together with the unit, the settings, the request hook, and the owners and modes of the files.

**Which files do I copy?**
Working as root, copy the unit and its drop-ins. Add any hooks folder or `EnvironmentFile=` file that the unit names. The destination is a folder that only root can read or write.

**Do the key and CA files belong in that folder?**
No. Omit both from the copies.

**When can the old versions go?**
Not until a runner's session has worked through the updated proxy. Up to that point, both the old Claude Code and the old proxy version remain on disk.

**What if the proxy doesn't meet the conditions for an in-place update?**
Set up a new proxy on a machine of its own. The old proxy keeps running, with its account, files, and key, until a runner's session has worked through its replacement. That advice doesn't apply when the old proxy may be exposed.